**One-shot tasks and early starts in Claude Code**

A one-shot task is a session-scoped scheduled task in Claude Code that fires once, such as a reminder, and then deletes itself. If it is scheduled for `:00` or `:30`, it can run up to 90 seconds early, which helps keep many sessions from calling the API at the same moment. When exact timing matters, choose any other minute. The cron expression `3 9 * * *`, for instance, uses minute 3 instead of the top of the hour.